Marcus, a technical lead, is preparing a slide on whether mixing keyword matching with meaning-based search helps find code, and he has two conflicting figures in his notes: 92.31% and 93.21%. Both appear in the Claude Cookbook guide "Enhancing RAG with contextual retrieval" (September 13, 2024).

The technique is Contextual BM25 hybrid search, which combines contextual embeddings (chunks embedded after relevant context is added to them) with Elasticsearch BM25 keyword search. The guide measured it with Pass@k, which checks whether the correct chunk appears in the first k results, on 248 queries over codebases. The printed evaluation output showed:

- Pass@5: 88.86%
- Pass@10: 92.31%
- Pass@20: 95.23%

The 93.21% figure comes from the guide's prose, which cites it as hybrid Pass@10, and it does not match the printed run. Marcus can label 92.31% as the printed result and note the discrepancy on his slide.